After a long conversation with Claude, a graduate student named Lucía has a solid plan for her lab's next round of experiments. Her advisor and two labmates need to read it and make changes, but right now the plan exists only in her chat window, where nobody else can edit it.

Her lab uses Notion, and the Notion connector in the Claude marketplace covers this case. According to its listing, the connector can "turn chats into docs": it saves research, plans, specs, and notes as Notion pages that a team can review and edit. Lucía can ask Claude to save the plan to the workspace, and it becomes a page her advisor and labmates open, review and revise. Among the tools the listing names is notion-create-pages.